**Our ops dashboard should page someone when a schedule stops because of a fault, but stay quiet when a human stopped it. Which field separates the two?**

Use `paused_reason` on the deployment. For a Claude Managed Agents scheduled deployment (beta), it takes one of two forms:

- After a deliberate pause call, `POST /v1/deployments/{deployment_id}/pause`, it is `{"type": "manual"}`.
- After an unrecoverable session-creation error pauses the deployment, `paused_reason.error.type` mirrors the `error.type` of the failed deployment run, the record written for that trigger attempt. An archived environment, for example, gives `environment_archived_error` in both places.

Page on the second form and put the error type in the alert. Unpausing clears `paused_reason`, so once the deployment is running again, look to the failed run record for the cause.